An architect at a twelve-person firm asks Daniel, the office manager, to "switch on" whatever lets Claude read her calendar from a Slack channel. Daniel, who administers the firm's Claude Team plan, spends ten minutes hunting for an enable button.

He has no setup to do. In Claude Tag, personal connectors, the tools like calendar or email that a user adds to their own claude.ai account, are on in Slack channels for every organization on the Team plan. An admin has nothing to set up.

The next step belongs to the architect. She adds the calendar connector to her own claude.ai account and asks Claude for something in a channel that needs it. Claude shows her a prompt that only she can see and asks whether it may use her connectors for that request.